If an attached memory store fails to appear on a self-hosted Claude Managed Agents sandbox, the choice of worker is one thing to check. Memory stores (public beta) hold text files that carry over between sessions, and on self-hosted environments a worker must download them and keep them in sync. Running the worker from the `ant` CLI leaves stores unmounted. The component that performs the download and sync is provided by the Python, TypeScript and Go SDKs under the name `EnvironmentWorker`.